**Q: How do I tell whether Claude Code picked up the gateway config?**

Run `/status` in Claude Code on the developer's machine and open the **Status** tab. Look for a base URL line, such as `Anthropic base URL`, which should show your LLM gateway's address. If you delivered the configuration through managed settings, the administrator-controlled settings pushed by MDM, registry policy, or configuration management, also read the `Setting sources` line: it should include managed settings.

A missing base URL line means the configuration didn't reach that machine, so look at how you delivered the settings file or variables.